A backend lead at a language school is reviewing a junior colleague's code, which retries instantly every time the live link to Zoom falls. The link keeps falling, and the lead wants to suggest concrete changes.

The WebSockets troubleshooting guide in the partner-built Zoom plugin for Claude (Anthropic's knowledge-work-plugins repository) recommends three fixes for Zoom WebSocket disconnects and reconnect loops.

First, refresh the access token proactively and reconnect with the new token. Tokens typically expire after about 1 hour, so the refresh should happen before expiry.

Second, implement exponential backoff with jitter. Backoff means waiting progressively longer between reconnect attempts, and jitter adds a random variation to each wait.

Third, keep only one active connection per subscription. Each subscription has a single-connection limit, and a new connection may close the previous one.